A website owner looking to keep a site out of Claude web search, whatever kind of content it holds, can choose among several controls that cover every content type. Deleting the content, password-protecting files and adding the `noindex` robots meta tag are three of them. Another targets the bots that Anthropic itself operates: the owner can disallow Anthropic's bots by following the dedicated instructions that Anthropic publishes for that purpose.